A batch run free of "bound to a different conversation" 400 errors doesn't prove that your code left each Claude conversation's history untouched. Some items may have held thinking blocks that failed the prefix check because earlier content changed. By default in Message Batches, the API drops those blocks, and on some models it can let them through, so the 400 never appears. To make an affected item resolve as `errored`, give it the value `"error"` at `params.thinking.block_binding.prefix_mismatch_behavior`, which is part of the `thinking-binding-controls-2026-08-01` beta for models with preserved thinking, such as `claude-fable-5-2`.